**Nothing prints and nothing starts. My whole TypeScript program is an agent, a session and the Managed Agents tool runner. I assumed the runner drives the conversation?**

It doesn't. The session tool runner in Claude Managed Agents (`client.beta.sessions.events.toolRunner`) covers one job: running allowed custom tool calls, returning their results and reconnecting. It will not show you what the agent says, and it never sends `user.tool_confirmation`, the event that answers a call paused for approval.

Your program is missing its second half, a streaming loop that runs in parallel with the runner. That loop opens `client.beta.sessions.events.stream(session.id)`, sends the `user.message` that starts the work, prints the text from `agent.message` events, and replies with allow or deny whenever a tool call arrives with `evaluated_permission` set to `"ask"`.